One morning Gareth, an operations manager at a design agency, notices that everyone in the company's Claude organization now sits on the same seat level. He wants to know how many people were affected and hopes to see what each person had before.

The Compliance API activity feed (`GET /v1/compliance/activities`) answers the first question only. Within a `claude_organization_settings_updated` activity, an `updates` entry of type `members_bulk_seat_tier_assignment` means all organization members were assigned one seat tier. `current_value` names that tier, and `member_count` gives the number of members whose tier changed.

The entry's `previous_value` is not populated, because members may have held differing seat tiers before the bulk assignment. This makes it an exception among settings updates, which normally show a before value. Gareth cannot rebuild the earlier arrangement from this entry, and the empty field is no sign of an error.